`read:analytics` is the API key scope required by Get Artifact Activity, the beta Claude API endpoint at `GET /v1/organizations/analytics/artifacts`. A key carrying this scope can retrieve an organization's daily artifact-creation activity, broken out by MIME type. In a curl request the key travels in the `Authorization` header as a bearer token:

```bash
curl -G https://api.anthropic.com/v1/organizations/analytics/artifacts \
    -H "Authorization: Bearer $ANTHROPIC_API_KEY" \
    -d 'date=2026-09-01'
```